**"Security First" in the plugin-dev skills**

"Security First" is one group of best practices that all skills in the plugin-dev plugin (Plugin Development Toolkit) emphasize for Claude Code plugins. It contains four items. Hooks should validate their input. MCP (Model Context Protocol) servers should use HTTPS or WSS. Credentials belong in environment variables. The plugin should also follow the principle of least privilege.